**Q: Google wants an extra parameter on the login URL before it issues refresh tokens. Can the Claude apps gateway pass arbitrary things like that? Could I also swap the redirect URI this way?**

Extra parameters are fine, but the redirect URI is off limits. `oidc.extra_auth_params` in `gateway.yaml` appends query parameters verbatim to the authorization request that goes to your identity provider. It's the override mechanism for provider-specific behavior, such as `access_type: offline` for Google refresh tokens, `domain_hint` for some Microsoft Entra tenants, or `acr_values` for step-up flows.

```yaml
oidc:
  extra_auth_params:
    access_type: offline
```

The Claude apps gateway manages the protocol parameters itself, so this field cannot override `state`, `nonce`, `redirect_uri`, PKCE, `scope`, `response_type`, `response_mode`, or `client_id`.